Classification consistency answers a question about stability: do similar support tickets keep getting the same classification from Claude as time passes? The metric is crucial for maintaining routing reliability. To measure it, keep a set of standardized inputs, test the model on them periodically, and work out the rate at which similar tickets are classified alike. The suggested target is a consistency rate of 95 percent or higher.